Kenji has a white paper from an engineer on his desk. The argument wanders and the tone is uneven, yet the technical statements are correct and the author's point must survive. He needs a real edit that does not quietly alter what the document says.

That is the job of `content-editorial-revision`, a skill in the Content Writer Skills - Automations.app plugin for Claude. As the plugin's listing puts it, the skill revises existing drafts for argument, structure, clarity, tone and precision. It also carries a boundary: it works without silently changing factual meaning, author intent or approved legal wording. The wandering argument and uneven tone are within what it revises, while the engineer's facts and intent are among the things that it does not change silently. Kenji adds the plugin from the Claude marketplace and uses the skill on the existing draft.